A `created_at.lt` bound set too close to the present causes silent, permanent loss when window polling the Activity Feed of Anthropic's Compliance API. Late-indexed activities are dropped, and once `created_at.gte` advances past them no later window can recover them. The 1-minute queryability figure is the documented indexing lag and should not be read as a soft recommendation. Security posture activities can take longer than 1 minute to become queryable.